A veteran buyer, Ruth, knows things no price list records: who shuts for the holidays, who discounts quietly, who refuses small orders. She asks where such knowledge fits when a formula ranks vendors.

The `supplier-selection` skill in Anthropic's StockPilot workshop (repository anthropics/cwc-workshops) keeps a table of supplier-specific overrides for its simulated suppliers, covering quirks that are not in the catalog data. For example:

- SUP-02 Alpine Wholesale is closed Dec 20 – Jan 3.
- SUP-04 Sierra Outfitters has an unlisted 3% price break at 250+ units.
- SUP-09 Summit Source enforces its minimum order quantity strictly and rejects purchase orders below it.
- SUP-07 Ridgecrest Imports has lead times sensitive to port congestion, so the stated lead is not to be relied on for an urgent order.

The skill tells Claude to apply these after computing the score and, if one changes the pick, to say so in the rationale.